Scattering cache breakpoints through a Claude API request by guesswork is a pitfall of prompt caching. A sound layout starts from which inputs are shared and byte-stable across requests and which ones change, accounts for the prefix-match invariant, uses a known breakpoint pattern and is checked against the anti-patterns. For agent loops, the robust shape is one explicit breakpoint on the static prefix plus top-level automatic caching for the tail. Only with such a design settled should `cache_control` markers be added.